# Two services, two jobs: what each project enables for Claude Models on Google Cloud (Anthropic managed)

Every Google Cloud project that calls Claude Models on Google Cloud (Anthropic managed) enables a pair of services. One carries the API and the other connects usage to the Google Cloud Marketplace subscription.

| | `claude.googleapis.com` | `anthropic-managed-claude.cloudpartnerservices.goog` |
| --- | --- | --- |
| Job | Serves the API and defines the IAM permissions | Marketplace service that attributes the project's usage to your subscription |
| Where it's needed | Every calling project | Every calling project |
| Known problem | Calls fail when it isn't enabled | `gcloud services enable` may be unable to find it |
| Fix | Enable it on the project you're calling | Run the command as the account that completed the Marketplace purchase, or contact your Anthropic account representative |

Although their jobs differ, a single command enables both. Put your own project ID in place of `my-project-id`:

```bash
gcloud services enable claude.googleapis.com \
  anthropic-managed-claude.cloudpartnerservices.goog \
  --project=my-project-id
```

The **APIs & Services** area of the Google Cloud console can do the same thing without a terminal. Either way, a project needs this only once. To confirm the result, list the enabled services and look for both names:

```bash
gcloud services list --enabled --project=my-project-id
```

Because enablement is per project, this step is also where setup begins for any project added later. The Marketplace subscription step isn't repeated. In the additional project, you enable the two services, set up the Anthropic organization, and then open the Claude Console.